**Finding the answer by block type and failing with a reason**

A response from `client.messages.create` in the Anthropic Python SDK carries its content as a series of typed blocks. When querying its graph with `claude-sonnet-5-5`, the Claude Cookbook's knowledge graph guide searches those blocks by type instead of picking one by position. If no block has type `"text"`, a `ValueError` is raised, and its message includes `stop_reason`. The search is a `next(...)` expression with a `None` default, and its result is named `text_block`.

```python
response = client.messages.create(
    model="claude-sonnet-5-5",
    max_tokens=4096,
    messages=[{"role": "user", "content": prompt}],
)
text_block = next((b for b in response.content if b.type == "text"), None)
if text_block is None:
    raise ValueError(f"No text block in response (stop_reason={response.stop_reason})")
answer = text_block.text
```